On January 27, 2027, from 9:00 to 9:45 AM PT, Anthropic scheduled a session on using Claude in government security work. Listed to speak were three Anthropic staff members: Michael Caracciolo, Omkhar Arasaratnam and Lizzie Alvarado Ford. The title Anthropic gave this webinar is "Best Practices for Government: Cyber Defense and Incident Response with Claude."